`managedMcpServers`, the Claude Desktop setting for managed MCP (Model Context Protocol) servers, received three additions in v20.24353.0 (2027-01-05). An entry could now set `displayName`, which is the name that users see. `replacesBuiltinTools.WebSearch` names the tool of that server that runs Claude's web search. Remote entries could also set `skillsEnabled`, which lets Claude use the skills that the server offers. `skillsEnabled` is off by default.